**Our admin controls plugins and hasn't made Productivity available. I assume that means I can't do the week-ahead meeting prep in Claude Cowork until they do?**

You can do it now. The Productivity plugin is an optional step in the week-ahead prep workflow. If your admin manages plugins and it isn't available yet, skip it and give Claude the prompt directly, which works without the plugin:

```
Look at my calendar for next week. For each meeting, pull the context: the last time we met, related Slack threads, attached or mentioned docs, and open items I owe them. Draft a one-paragraph agenda for each and flag the three I most need to prep for. Write it all to a single week-ahead doc for Sunday night.
```

The plugin's contribution is ready-made skills such as `/start`.